Black text at size 14 is what the research-agent PDF skill in anthropics/claude-agent-sdk-demos specifies for an annotation on a non-fillable form when no styling is given. FORMS.md lists 14 as the default for the optional `font_size` and 000000 as the default for the optional `font_color`, a color written in RRGGBB format. The words themselves go in `text` and are placed as an annotation where the field's `entry_bounding_box` lies. All three keys belong to the `entry_text` object in `fields.json`, which can be as short as this:

```
"entry_text": {
  "text": "X",
}
```